Who can see a Claude Code session that connected itself to Remote Control at startup? Only you: the session shows up in your own account's Claude apps, and the automatic connection extends access to no other person. The reason is that the sign-in uses your personal claude.ai account. This describes Remote Control auto-connect, the feature you turn on by running `/config` and setting **Enable Remote Control for all sessions** to `on`, or by setting `remoteControlAtStartup` to `true` in settings.